**Q: First time setting up Claude Code with Google Cloud, and I get "Could not load the default credentials". What am I missing?**

Claude Code needs Google Cloud credentials to use Google Cloud's Agent Platform (formerly Vertex AI), and there are two direct ways to supply them.

One is to set up Application Default Credentials with `gcloud`, the Google Cloud SDK's command:

```bash
gcloud auth application-default login
```

The other is to set `GOOGLE_APPLICATION_CREDENTIALS` to the path of a service account key file. In Bash or Zsh, substituting your own path:

```bash
export GOOGLE_APPLICATION_CREDENTIALS=/path/to/key.json
```

If you choose the variable, export it in the shell where you launch `claude`.